**Whose APIs a directory MCP server may call**

Before submitting an MCP server to Anthropic's connector directory, an author should ask whether the APIs behind it are theirs. Two answers qualify: the APIs are first-party, belonging to the author, or the author proxies them legitimately. An API that fits neither case doesn't meet the criteria. The address matters as well, because the server's domain should correspond to the author's service. Anthropic calls this requirement API ownership.